**Q: I'm building a host, and running UI code from some MCP server I don't control makes me nervous. What keeps it contained under MCP Apps?**

The concern is one that SEP-1865 (MCP Apps, created 2025-11-21, Final status) shares: it says that hosting interactive content from potentially untrusted MCP servers calls for careful security consideration. One of its mitigations is iframe sandboxing. Every piece of UI content runs inside a sandboxed iframe whose permissions are restricted, and the SEP describes this sandboxing as mandatory. The full threat model analysis is in the MCP Apps specification in the modelcontextprotocol/ext-apps repository. Because the SEP is a record of the accepted design, take authoritative requirements from the current specification.